A turn-scoped system message is the way to deliver the parallel-calls instruction to Claude Fable 5.1 in long agent loops. The application sends it after each round of tool results. The instruction itself tells Claude to batch tool calls that do not depend on each other, and the sample version opens with this sentence:

```text
If you intend to call multiple tools and there are no dependencies between the tool
calls, make all of the independent tool calls in parallel.
```

This delivery guidance is given for Claude Fable 5.1 specifically and for agent loops that run long.